At a university, a course-catalog assistant must show a token to the campus gateway, and the Claude API behind the gateway needs the project's key. Passing both to the client worked until the SDK upgrade, which allows one credential per client.

The token stays as the client's credential and the key becomes a default header. In the Python `anthropic` SDK v2:

```python
client = Anthropic(auth_token=token, default_headers={"X-Api-Key": key})
```

In the TypeScript `@anthropic-ai/sdk` v1:

```typescript
const client = new Anthropic({
  authToken,
  defaultHeaders: { "X-Api-Key": apiKey }
});
```

Requests now leave with the token in `Authorization` and the key in `X-Api-Key`, a header in which the Claude API still accepts a key. One change belongs to the gateway: it has to remove its `Authorization` header before forwarding the request, because the Claude API expects one credential for each request.